**Q: Managed Agents webhooks are marked "unconfirmed" for Claude Models on Google Cloud (Anthropic managed). Is that a polite way of saying unsupported?**

It isn't. "Unconfirmed" means support wasn't verified in either direction, so the feature may or may not work on this Anthropic-operated platform. Managed Agents webhooks carry that status, and so do thinking block-binding controls (`thinking.block_binding` with `input_transformations`). Look at the feature's documentation page first. If there is no page, or it doesn't name this platform, treat the feature as unverified and test it before your code depends on it.

OpenTelemetry tracing of API spans (destinations) follows a separate rule: it is available on this platform only if the API tracing documentation page names Claude Models on Google Cloud (Anthropic managed).